Novasol's plugin for Claude lets a user refine a holiday home search on the fly. The Claude marketplace listing gives four ways to do so: change the dates, shift the destination, tighten the budget or add amenities. According to the listing, the results update instantly after any of these changes.